**Clicking the middle mouse button through the beta Messages API**

A click of the middle mouse button has its own action in the beta Messages API's computer toolset. The location is either an (x, y) pixel coordinate given in the call or, when `coordinate` is absent, the place where the cursor currently sits. In the Claude API reference the input for this is `BetaComputerMiddleClickInput`, carried by `BetaComputerMiddleClickToolUseBlock`, and the action's `name` value is `"middle_click"`.

```
toolset_name: "computer"
name: "middle_click"
input: BetaComputerMiddleClickInput
```